**Worked example: "why did sign-ups drop on Tuesday?"**

Anthropic's data team used this question in August 2026 to show what its Slack analytics agent, built on Claude Tag, needs beyond access to the warehouse.

**With a knowledge skill only.** The team originally planned to supply just this skill, a markdown instruction file that teaches which tables to use and how the semantic layer is organized. It concluded that such an agent would give correct numbers without reaching useful insight, since open-ended questions require knowing how an analyst would handle the data.

**With analytics skills added.** The analytical writing skill orders a finding as TL;DR first, then number, mechanism and caveat, with hedging matched to confidence. The charting skill covers chart type per question, color palettes, and cases where a table beats a plot. For a related question such as "where are users dropping off in onboarding?", the funnel analysis skill supplies canonical stage definitions so that answers stay consistent.

**With business context added.** The cause of a drop often isn't in the data model. It is frequently scattered across Slack threads, incident trackers, release notes and docs. The team therefore wired Claude Tag into an internal knowledge index that catalogs documents, discussions and events across Anthropic. When a metric moves, the agent can search it for contemporaneous context, such as an incident, a flipped feature flag or a competitor announcement. The team's illustrative answer reads: "sign-ups dropped 12% Tuesday: there was a payment-service incident open 9-11am that morning, and the dip is concentrated in the affected region."

For other organizations, the team rates a knowledge graph, internal search, or well-organized incident and changelog feeds as the highest-leverage information to connect after the warehouse. Claude Tag can also be connected to read key Slack channels for context.